**The ticked box in the Linear connect form**

Gustavo, an office manager who doubles as admin, habitually unticks every optional extra when he installs software. While connecting Linear so that Claude can file tickets from threads, he sees a selected box offering to include something additional, and he is about to clear it.

In Claude Tag's connect form for Linear, that box includes the Linear plugin, and it should stay selected. The plugin comes from Anthropic's plugin marketplace. It is paired with the Linear connector so that Claude knows how to call Linear's API.

The form may not show the offer. In that case the admin adds the Linear plugin on Claude Tag's **Skills and plugins** tab instead. Gustavo's form does show it, so he leaves the box as it is, fills in **Claude's API key**, and saves with **Connect**.